The HighQ plugin for Claude retrieves data from iSheets, one of the places in HighQ that it reads alongside files and folders. Its Claude marketplace listing shows six tools for iSheets: `list_isheets`, `list_isheets_with_configuration`, `list_isheet_columns`, `list_isheet_views`, `list_isheet_audit_events` and `search_isheet_items`. Access through these tools is read-only, as it is for the whole plugin.